**The usage forwarding check for Claude Desktop on 3P gateways**

The usage forwarding check verifies that an LLM gateway for Claude Desktop on 3P (third-party) returns the provider's `usage` object unchanged. Pick a request and find its `usage` object in the gateway's upstream response log. Compare it with the `usage` object that the client receives for the same request. The two should be identical. The check matters because a session relies on `usage` to count a conversation's tokens.